Usage logs from a courier firm's driver-support agent show no cache reads at all, and the developer is about to launch a search over models and prompts anyway.

The Claude API skill has a second command for her to know about: `cost-optimize`, distinct from `hillclimb`, which searches over candidate changes such as effort, model and prompt edits. In Anthropic's tau2-bench retail work, the public harness as shipped sent the whole conversation uncached on every turn. An earlier run of `cost-optimize` produced the prompt caching configuration for it, with one cache breakpoint on the system prompt and another on the latest message. Both `hillclimb` searches, run on September 6, 2026, had that caching on. Following the same order, she would fix the uncached loop with `cost-optimize` first and then search from the cached starting point.